**`compact_20260112`: dropping messages before the block**

`compact_20260112` is the Claude Messages API edit for compaction at a token threshold, and it marks its place with a `compaction` block. Normally the messages ahead of that block can be dropped. Keep them in two situations. One is when an async tool call, answered with `status: "running"` and not yet finished, was still running at the block. The other is when no summary was generated: the block's `content` is then `null`, the API ignores the block, and nothing has been compacted.